Publishing a JSON Web Key Set (JWKS) is your responsibility when you authenticate with client assertions in the Claude Platform OAuth beta. The key set holds the public keys of a service that runs inside your own infrastructure and signs short-lived JWTs for your back end to use. A team that expects Anthropic to fill this role has it backward, since Anthropic never does. The service that signs the JWTs and publishes the keys is your identity provider.